An open-source project lead lets anyone on the internet submit plugins to his marketplace. Before he adds an automated review to a CI job that also does other work, he asks what access the review step would inherit.

The isolation note in the README for `scan-plugins`, an action in anthropics/claude-plugins-community, addresses this. The action runs as a step inside the calling job, so it shares that job's `GITHUB_TOKEN`.

For repositories accepting fully untrusted submissions, the README recommends running the action in a separate job with empty permissions for stronger isolation:

```yaml
    permissions: {}
```

His repository fits that description, so he moves the `scan-plugins` step out of the shared job, gives it a job of its own, and sets `permissions: {}` there. The token that the step shares is then that job's token and not the one from his other work.